**`mcp-tunnels-2026-05-19` and `org:manage_tunnels`**

The beta header value `mcp-tunnels-2026-05-19` and the scope `org:manage_tunnels` are what existing integrations use to call `GET /v1/organizations/tunnels`, the deprecated Anthropic Admin API endpoint that lists an organization's MCP tunnels.

```
anthropic-beta: mcp-tunnels-2026-05-19
```

This combination continues to work only for the length of the migration window. After the window, the endpoint will be removed, and its successor is `/v1/tunnels` on the Claude API.